British buyers are the only audience for a guitar price comparer, so its developer tries allowing just `co.uk`, plus the office stock server by its IP address and a machine called `intranet`. All three entries are invalid.

The `web_search` and `web_fetch` tools in Claude Managed Agents run on Anthropic's servers, and their `allowed_domains` and `blocked_domains` lists refuse these kinds of entry with a 400 `invalid_request_error`:

- IP addresses in any form
- bare TLDs or registry suffixes such as `com` or `co.uk`
- single-label names such as `intranet`
- `localhost`, and hosts ending in `.localhost`, `.local`, `.internal`, `.localdomain` or `.invalid`

A whole suffix can be neither allowed nor blocked, so the developer names each retailer's hostname individually, up to 64 per list. For leaning searches toward a country, `web_search` has the separate `user_location` setting.